`module "anthropic_cms"` is the Terraform block that declares a platform's buckets for Enterprise Frontier Safeguards (EFS, beta) on Claude models on Google Cloud (Google managed). It lives in `main.tf`, saved beside the `module` folder. The value for `anthropic_org_id` comes from the Claude Console's organization settings, and `buckets` takes one entry per region (a group of endpoints) that you chose.

```hcl
module "anthropic_cms" {
  source           = "./module/cms-setup"
  project_id       = "BUCKET_PROJECT_ID"
  anthropic_org_id = "YOUR_ANTHROPIC_ORGANIZATION_ID"
  contents         = "records_transcripts_cases"

  buckets = {
    us = {
      name           = "YOUR_BUCKET_US"
      location       = "us-west3"
      endpoint_group = "us"
    }
  }
}

output "anthropic_enrollment" { value = module.anthropic_cms.enrollment }
```